**Q: I've done plenty of debt intakes by hand. I'd guess the consumer defaults in the legal-clinic plugin ask how collectors are reaching the client because of the FDCPA?**

Yes. The default consumer list in the `/legal-clinic:client-intake` skill, from Anthropic's claude-for-legal repository, includes who is contacting the client and how, and marks that item for its relevance to the FDCPA (Fair Debt Collection Practices Act).

Four other topics complete the list: the type of debt or dispute; documentation such as contracts, statements and collection letters; whether anything has been filed against the client; and timeline urgency, which here means answer deadlines, garnishment or judgment. These defaults apply when the clinic has provided no consumer template of its own.